Helen, a retired teacher, asks for a dinner reservation for six on Friday. Midway through the call, the restaurant's host wants to know whether the party prefers the patio or indoors, a detail Helen never mentioned. She had wondered what would happen with a question like that.

With PlaceCall, a plugin in the Claude marketplace that calls US businesses with an AI caller, the question comes back to her. When a business asks something the user's request didn't cover, PlaceCall asks the user in the chat and relays the user's answer to the call. Helen sees the patio question appear in the chat, types that indoors is better, and PlaceCall passes that answer along to the host, so the decision about seating remains hers.